# How to get past an unexpected sign-in request in the Claude Code VS Code extension

An unexpected sign-in request in the chat panel of the Claude Code extension for VS Code has a different fix depending on the case.

## Case 1: the panel says `Not logged in · Please run /login`

A sign-in screen opens automatically, and you sign in there. When no screen appears, open the Command Palette (`Cmd+Shift+P` on Mac, `Ctrl+Shift+P` on Windows/Linux) and run **Developer: Reload Window**.

## Case 2: `ANTHROPIC_API_KEY` is set in your shell

You have two options. One is to sign in with your Claude account. The other is to use the key, which takes three steps:

1. Install the standalone Claude Code CLI, the `claude` command that runs in a terminal.
2. In the shell where the variable is set, start the CLI and approve the key:

   ```bash
   claude
   ```

3. Quit VS Code, then launch it again from that same shell so that it inherits the variable:

   ```bash
   code .
   ```

The shell matters in both commands. It has to be the one in which you set `ANTHROPIC_API_KEY`.

## If you send a prompt and Claude doesn't respond

The standalone CLI helps here too. Install it if you haven't, run `claude` in your terminal, and look for a more detailed error. After that, report the problem.